**Q: Tomorrow I have to whiteboard Claude's browser use tool for my team. What's the flow, start to finish?**

Draw a loop that runs inside your own application, with four steps:

1. Send a Messages API request with a `browser_toolset_20260801` entry in `tools`, any other tools you want, and a prompt that involves webpages.
2. Receive one or more member tool calls (individual operations such as `navigate` or `read_page`) in a response whose `stop_reason` is `"tool_use"`.
3. Run those calls in order against the browser you operate, and send the results back.
4. Continue: further member calls return you to step 3, and a text reply to the user ends the loop.

Label the browser box as yours, since the actions don't run on Anthropic's side.